**No thinking, or a thinking budget: what replaces each on Claude Sonnet 5.6**

Two older setups need rework when Messages API code moves to Claude Sonnet 5.6, where thinking is always on. If requests ran with no thinking, on any earlier model, give them a higher output limit and use adaptive thinking with effort at `low`. If requests set a thinking budget, which is a migration step for Claude Sonnet 4.6, Sonnet 4.5, Sonnet 4, and Haiku 4.5, drop the budget and choose an effort level. In both cases the field that holds the level is `output_config.effort`.